Wrong person, vagueness and missing trigger phrases are the faults that spoil a Claude Code skill's frontmatter description, as these three lines show:

```yaml
description: Use this skill when working with hooks.  # Wrong person, vague
description: Load when user needs hook help.  # Not third person
description: Provides hook guidance.  # No trigger phrases
```

A good description for the same subject names what users ask for:

```yaml
description: This skill should be used when the user asks to "create a hook", "add a PreToolUse hook", "validate tool use", "implement prompt-based hooks", or mentions hook events (PreToolUse, PostToolUse, Stop).
```

Both sets of examples come from the plugin-dev plugin's skill-development skill.